**Reading `manifest_error_code: "marketplace_validate_deadline_exceeded"`**

When a validation report from the Claude Enterprise Plugins API has `manifest_error_code` set to `marketplace_validate_deadline_exceeded`, the check of the plugin marketplace content did not finish within its 120-second allowance. This can come from `validate_repository` or from `validate_archive`. Because a validation may take the full 120 seconds, the calling client should be configured with a timeout well above that figure.

```json
"manifest_error_code": "marketplace_validate_deadline_exceeded"
```